**Reaching a frequently used Claude project faster**

A user who returns to the same Claude project often can make it quicker to reach. The current way to do this is to pin the project, an action that replaced starring from earlier versions of the project page. Other management options cover different situations: editing changes the project's details, while archiving and deleting are the two choices for a project that is no longer needed.